**What does the estate-and-tax-brief skill in Claude for Financial Advisors actually produce?**

It prepares a meeting-ready estate and tax brief for one household. The skill belongs to Claude for Financial Advisors, Anthropic's plugin of ready-to-run workflows for Claude Cowork, published in the GitHub repository anthropics/claude-for-financial-advisors. A skill here is a set of plain written instructions that Claude follows. The purpose of this one is to give an advisor a clear read on a single question: are the household's accounts actually set up the way its estate plan intends? The plugin describes itself as educational and operational support for advisors, not investment, legal or tax advice, so the advisor still exercises judgment and makes the recommendation.